**Q: Bouncing users out to a browser feels clunky. Can my Zoom App authorize them without leaving Zoom, and what does the frontend do?**

Yes, through In-Client OAuth, where authorization happens inside Zoom with no browser redirect. The Zoom Apps SDK OAuth reference in the partner-built Zoom plugin (Anthropic's knowledge-work-plugins repository) has the frontend fetch a `codeChallenge` and `state` from your backend, listen for `onAuthorized` to post `event.code` and `event.state` back, and then call `zoomSdk.authorize`:

```javascript
const { codeChallenge, state } = await fetch('/api/auth/challenge').then(r => r.json());

zoomSdk.addEventListener('onAuthorized', async (event) => {
  await fetch('/api/auth/token', {
    method: 'POST',
    headers: { 'Content-Type': 'application/json' },
    body: JSON.stringify({ code: event.code, state: event.state })
  });
});

await zoomSdk.authorize({ codeChallenge, state });
```